**Q: Which image file actually gets attached to my HubSpot post when I use canva-creator?**

A permanent PNG export of the design. The canva-creator skill in Anthropic's small-business plugin exports every successful candidate design, in one of two ways. Over Canva's REST API, Claude creates an export with `format.type: "png"`, polls until it succeeds, and captures `urls[0]`:

```
POST /v1/exports
GET /v1/exports/{job_id}
```

With the Canva MCP connection, it calls the `export-design` tool with the design ID.

These permanent URLs are what get embedded in previews and later attached to the HubSpot post. The thumbnail that comes back in Canva's autofill response is never used downstream.